**An opening stream event that cannot be classified yet**

This event in a Claude API stream from Claude Mythos 5.2, possibly after a normal pause of several seconds, does not reveal what the block holds:

```sse
event: content_block_start
data: {"type":"content_block_start","index":1,"content_block":{"type":"thinking","thinking":"","signature":""}}
```

A client using `display: "updates"` with the `thinking-display-updates-2026-08-18` beta should wait for the `content_block_delta` events. If a `thinking_delta` brings text, the block is Claude's note on the coming tool call. A `signature_delta` and `content_block_stop` finish it before the tool block starts. Such a block is a progress update.